**Give me the decision table: which Claude API requests call for a user profile?**

I'm sorting our traffic into buckets and need the rule for each.

**Answer:** On Claude Platform, the rule follows who the request is for. A user profile is a record that lets Anthropic tell one end customer's requests apart from yours and from other customers'.

| The request is for | User profile |
| --- | --- |
| An end customer who gets zero data retention (ZDR) from you on certain models | Required |
| An end customer using an Anthropic program, such as the Cyber Verification Program, through your platform | Required |
| Any other end customer | Required if Anthropic has told you your platform must use profiles |
| Your own usage | Not needed |

Ask your account team about any bucket you can't place.